**Confirming that Claude's Microsoft 365 tools have their permissions**

Seeing **All permissions approved** tells a Team or Enterprise organization that the Microsoft 365 connector tools shown there hold the Microsoft permissions they depend on. The route to that message starts at **Organization settings > Connectors** in Claude. From the **Microsoft 365** row's menu, choose **See details**, then the **Tools** or **Configuration** tab if the page has tabs. A Microsoft sign-in window may open during the check, and it takes a work or school account. The control that starts all of this is **Test permissions**.